Staff at a veterinary clinic ask a reference assistant about toxic plants, and the app keeps a long handbook in Claude's prompt cache. Occasionally a question is refused, so the app resends it to another Claude model. The developer notices that each resend pays to cache the same handbook again.

Fallback credit, a beta feature of Claude Platform, removes that double cost. When the original request is sent with the beta `fallback-credit-2026-07-01`, a refusal can carry a credit token. On a retry that redeems the token, the tokens that the refused request read from its cache are billed at the fallback model's cache read price instead of its cache write price. The read price differs by model, so the saving depends on which model takes the retry. The feature itself has no charge, and the rest of the retry is billed at the usual model prices.